Fetching the output of an MCP (Model Context Protocol) task succeeds only after the task has reached `completed`. Asking while it is `working`, or after it ended as `failed` or `cancelled`, has to produce an error, as does asking in any other status. The output can be fetched repeatedly for as long as the task stays available. The method for this is `tasks/result`, sent by the party that started the task. It is specified this way in SEP-1686, the 2025-10-20 proposal preserved as history of the `2025-11-25` specification's experimental tasks feature.